When an application built on Claude needs lower latency, one lever is available because Anthropic's models do not all have the same capabilities and performance. Speed has to be weighed together with intelligence and cost to find the fit for a given need. The evaluation set in the Claude Cookbook RAG (retrieval augmented generation) guide of July 2, 2024 describes this latency technique as choosing the appropriate Claude model.